Up to 24 hours is how long a task in progress in a Claude chat can keep going after its user loses access because of their IP address. The user has no way to view or steer the chat from an unlisted network. Anthropic lists this as a limitation of the IP allowlist for Claude Enterprise organizations, which is a beta feature.